**Provider arguments versus credential settings: `organization_id` and `workspace_id`**

`organization_id` and `workspace_id` each exist in two roles around the Anthropic Terraform provider. As provider arguments, they have a single origin, the provider block:

```hcl
provider "anthropic" {
  organization_id = "00000000-0000-0000-0000-000000000000"
  workspace_id    = "wrkspc_00000000000000000000000"
}
```

As settings in a profile file, they are part of the credential, and so are the federation environment variables `ANTHROPIC_ORGANIZATION_ID` and `ANTHROPIC_WORKSPACE_ID`. None of those populate the arguments. A `workspace_id` in a profile, for example, says which workspace to sign in to.